Suppose a Claude API snippet that begins with two `#` lines gets pasted into a console project that already has a `.csproj`:

```csharp
#!/usr/bin/env dotnet
#:package Anthropic@*
```

The build stops, because those lines are meant for .NET file-based apps. Deleting both fixes it. The standard setup doesn't need them, since `dotnet add package Anthropic` already provides the package reference for the Anthropic C# SDK. The error that identifies this situation is `CS1024: Preprocessor directive expected`.